**Q: My status line script works in my terminal, but it can't find a tool it calls when Claude Desktop runs it. Why?**

Claude Desktop on third-party (3P) runs the status line program with its own working directory and `PATH`, not your terminal's. On macOS and Linux, the working directory is `/` and `PATH` is:

```
/usr/bin:/bin:/usr/sbin:/sbin
```

On Windows, the working directory is `System32`, and `PATH` holds the System32, Windows, and Windows PowerShell folders. A tool installed anywhere else won't be found by its name alone, so call other tools by their full path. Relative file paths also start from that working directory rather than from the folder that holds your script.